**How can my Claude video agent tell whether the dialog lands at the right moment?**

*The agent generates videos with spoken lines, and I want it to confirm that the speech is placed where it belongs.*

Have Claude produce timestamped captions and examine them. In the agent's system prompt, instruct Claude to use the bash tool to run whisper.cpp and generate caption files with timestamps. The instruction can read:

```
Use the bash tool to run whisper.cpp and generate caption files with timestamps to verify dialog placement
```

The timestamps give Claude something it can read to verify where the dialog falls in the video. This is an example of environment inspection, in which Claude observes the result of its own action instead of assuming that the action worked.